**Q: I lead a customer success team, and one person's "yellow" is another person's "red". Can Claude Cowork help us rate accounts consistently?**

Share a customized `/pipeline-review` skill with the team. `/pipeline-review` is the skill in the Sales plugin for Claude Cowork that scores account health. Once you have customized it, the skill carries your usage thresholds, your risk rules and your summary format. When you share that version with teammates, every customer success manager (CSM) scores health the same way, and red, yellow and green mean the same thing across the whole book of accounts.